The `enabled` field, set to `False` in a Python channel update, turns Claude off in that Slack channel. C# and Go call it `Enabled`. Every other Claude Tag setting on the channel stays as it was.

```python
client = anthropic.Anthropic()

channel = client.beta.organization.claude_tag.slack_channels.update(
    "slch_011CZkZmRt4vNq8sHbYw2KdX",
    settings={"enabled": False},
)

print(channel.settings.enabled)
```

The returned channel lists the settings it stores and omits those it inherits. The Claude Tag API is in beta, for Claude Enterprise organizations only.